`Channels Claude isn't in` is a part of the search results on the Channels tab of the Claude Tag admin console. It lets an admin give a public Slack channel its settings page early, before Claude Tag has been added to that channel. Channels that already have Claude Tag don't need it: adding Claude Tag to a channel in Slack makes the channel show up automatically as a scope (a configurable entry with its own page) under its workspace. The tab's search field finds a channel by name or by ID.